Claude Sonnet 4.5 is retired, except on Amazon Bedrock (bedrock-runtime). Its tool use system prompt, the special prompt automatically included to enable tool use when a request provides at least one tool, takes 496 tokens if `tool_choice` is `auto` or `none`. If `tool_choice` is `any` or `tool`, the prompt takes 588 tokens. Either count is added to the request's normal input and output tokens when the total cost is calculated.